When a brand's visibility, favorability or accuracy shifts, a marketer typically wants to know why it happened, which sources were behind it and where rival brands are gaining ground. Answering these questions inside Claude is what the Bluefish plugin's marketplace listing claims it does. Bluefish appears in the Claude marketplace under the tagline "Agentic Marketing for the Fortune 500".